**Q: Our product manager sent me the launch blurb for a new AI feature. Can I drop that in as the system description for the aia-generation assessment?**

Not as written, if it is marketing copy. The default template of the aia-generation skill, in the ai-governance-legal plugin of anthropics/claude-for-legal, asks for what the system does in "plain English — not marketing". System description is the first numbered part of the AI impact assessment, and it has four more fields:

- **Model / vendor:** who is providing the AI.
- **Deployment mode:** Assistive, Augmentative or Automated.
- **Output type:** text, score, classification, recommendation or action.
- **Status:** Not started, Pilot or Production.

These fields belong to the default layout, which the skill uses when no house-style seed structure was captured.